**Where the `~~conversation intelligence` connector is used**

The `~~conversation intelligence` connector is an optional part of the Common Room plugin, a partner-built plugin in the anthropics/knowledge-work-plugins GitHub repository. The placeholder stands for whichever conversation intelligence tool the user connects. It is used in the call-prep skill, which logs what came out of a call from that call's transcript and analysis. If none is connected, the skill asks the seller for notes instead.